**A customer asks to keep EFS data in their own bucket**

When an Enterprise Frontier Safeguards (EFS, beta) end customer on Google Cloud needs a bucket of their own, the platform begins by asking its Anthropic account team for the complete procedure. Next, the customer proves ownership of the Google Cloud project where the key or bucket lives, and Anthropic approves the customer. Any attempt to set the resource sooner fails with a 400 error. After that, the platform puts the key and bucket on the customer's user profile through the data controls API, also in beta.